**Conviso MCP Server: which writes have shortcuts?**

The curated shortcuts in the Conviso MCP Server cover the most common writes to the Conviso Platform. One changes the status of an issue. Others create records of four kinds: vulnerabilities, projects, assets and tickets. Two more start work on the platform, with one running DAST and another triggering an AI-pentest. These shortcuts are one of the server's two forms of write tool. The other is a generic allowlisted mutation engine with list, describe and execute operations, which sits beside the shortcuts as the general-purpose route for writes from an MCP client.